**Q: We have a dozen channels using @Claude. I assume it's one identity profile per channel, so I'd need to make a dozen copies?**

Copies aren't needed, because the relationship isn't one-to-one. An @Claude identity profile, a named and reusable bundle of policy, is bound to scopes. The `config-guide` skill of the `claude-tag-troubleshoot` plugin names three kinds of scope: the organization, a workspace agent scope, or a channel agent scope.

Binding is many-to-many. One profile can be bound to many scopes, so a single profile can serve all twelve channel agent scopes. One scope can also have many profiles bound to it, so a given channel can carry that shared profile along with others.